A newsroom tool lets an agent file story alerts in Slack. An editor's tokens have been renewed, and the Java developer is gathering the server URL, client ID and secret again, expecting to rebuild the original login object from scratch.

Claude Managed Agents (beta) has dedicated classes for changing an MCP OAuth credential held in a vault, the store for MCP server logins. `BetaManagedAgentsMcpOAuthUpdateParams` carries the new `accessToken`, `expiresAt` and `refresh`. Inside it, `BetaManagedAgentsMcpOAuthRefreshUpdateParams` carries the new `refreshToken`:

```java
var newAuth = BetaManagedAgentsMcpOAuthUpdateParams.builder()
    .accessToken("xoxp-new-...")
    .expiresAt(OffsetDateTime.parse("2026-05-15T00:00:00Z"))
    .refresh(BetaManagedAgentsMcpOAuthRefreshUpdateParams.builder()
        .refreshToken("xoxe-1-new-...")
        .build())
    .build();
```

These replace the creation-time pair, `BetaManagedAgentsMcpOAuthCreateParams` and `BetaManagedAgentsMcpOAuthRefreshParams`. The `newAuth` object goes to `.auth(...)` on `CredentialUpdateParams`, which is sent with `client.beta().vaults().credentials().update(...)`.